**Q: I noticed the report-builder skill's pipeline example pulls nearly everything from HubSpot but gets revenue from QuickBooks. That looks intentional to me. Is it?**

It is deliberate. In that sample report spec (saved report definition) from Anthropic's Small Business plugin, four metrics come from the HubSpot CRM, while revenue realized, meaning invoices paid in the period, comes from the books in QuickBooks:

```
Revenue realized  =  invoices paid in period                [QuickBooks]
```

The spec's Notes field gives the reasoning:

```
Notes:        Revenue realized is deliberately from the books, not the CRM.
              CRM deal values are forecasts; invoices are facts.
```

The example owner had asked how the pipeline was converting each month and "what it's actually worth."